While preparing an annual review for a retired couple, a senior advisor mentions that a report from the firm's portfolio software would be useful. She is curious whether Claude will simply start one, and what she will see during the wait.

The Claude for Financial Advisors plugin from Anthropic has rules for portfolio systems that run reports but return no structured holdings, kept in `partials/rules/report-only-systems.md`. They class running a report as a job in the system rather than a read, so it is handled differently from a lookup. Claude is told to do three things. It confirms with the advisor before running the report. It says roughly what the report will contain. While the report runs, it says what is happening rather than waiting in silence. Listing the available reports and reading their parameters remain reads that need no confirmation.